Workers in a Managed Agents multiagent team have their own prompts, and the server never reveals them to the agent that delegates the work. That coordinating agent knows only what the developer tells it. Since the cost case for pairing a frontier planner with cheap readers also rests on the planner having a true picture of its workers, the developer must write an accurate account of worker behavior into the orchestrator's own prompt.